**What's the difference between `./scripts/lint` and `./scripts/format` in the Anthropic Python SDK repo?**

In anthropic-sdk-python, `./scripts/lint` is the checking step. It runs five things: ruff, a dependency-cap check, pyright in strict mode, mypy, and a smoke test that does `import anthropic`. The formatting step is `./scripts/format`, which runs `ruff format` and `ruff check --fix`. It reaches beyond Python files too, since it also formats the code blocks in `README.md` and `api.md`. Ruff therefore appears in both scripts, while the two type checkers, pyright and mypy, are listed only under `./scripts/lint`.